A backend engineer liked one option at the end of his coding assistant's effort control, but selecting it always pushed effort to xhigh. He wants that option while working at a lower level.

Claude Code 2.1.284 made Ultracode its own toggle in `/effort`, the command for setting the effort level. Ultracode no longer forces xhigh effort, and it stays on at any effort level. He can press Tab in `/effort`, or use the command form:

```
/effort ultracode [on|off]
```

His colleague, who uses Claude Code in VS Code, sees the same idea in the panel. There, an Ultracode on/off switch under the Effort slider replaced the slider's Ultracode stop. The model pill shows "· Ultracode" at any effort level, so she can tell that it is on.